**What do we give up by letting the tunnel client skip TLS inspection?**

*Leaning toward the exemption for our Claude Enterprise MCP tunnel, but I'd like the downsides before I ask for it.*

There are two costs. First, your forward proxy needs an inspection exemption for two hostnames. Second, the exempt connections go out without a Tenant Restrictions header, which means Tenant Restrictions (network-level access control) don't apply to them.

In return, the forward proxy can't read the tunnel's connect token. It sees only the setup component's requests, along with the setup token. The alternative is to inspect all connections, and that is suitable only when you trust the proxy with both tokens.